**Q: Setting up a federation rule for Claude Code Action. I believe the expected audience should be `https://api.anthropic.com` and I can skip any audience input in the workflow. Confirm?**

Confirmed. For Workload Identity Federation, Claude Code Action requests the GitHub OIDC token with the audience `https://api.anthropic.com` by default. Your federation rule, the Claude Console object that matches your repository's OIDC claims to a service account, should therefore set its expected audience to that value. Leaving the rule's audience unmatched is the other supported choice.

The action does have an `anthropic_oidc_audience` input, but you should use it only if your rule expects a different audience from the default.